**Q: If Claude gives me a market share figure through IDC Quanta, will it match IDC's own number? And can I see where it came from?**

According to Anthropic's October 28, 2026 article on IDC, yes on both counts. IDC Quanta, IDC's technology intelligence platform, gives Claude the same data and definitions that an IDC analyst works from. The article says that, as a result, a market share or growth rate matches what IDC would publish. For tracing a figure, each answer cites the IDC document or dataset it came from, so the citation identifies the IDC material behind the number.